Seven of the fifteen tools in one Claude marketplace listing concern interactive visualizations known as Dives. Four of them follow the same naming pattern: `save_dive`, `read_dive`, `update_dive` and `delete_dive`. The remaining three are `get_dive_guide`, `list_dives` and `share_dive_data`. This group of tools belongs to the MotherDuck integration, which connects AI assistants to a MotherDuck data warehouse.